**The `experimental-ext-server-card` repository**

`modelcontextprotocol/experimental-ext-server-card` is the repository where, per SEP-2127 (created 2026-01-21, Final, kept as a historical record), the MCP Server Card extension is incubated, graduating to `ext-server-card` on acceptance. Server Cards are pre-connection metadata documents for remote Model Context Protocol (MCP) servers. The repository holds the authoritative TypeScript schema, the JSON Schema generated from it, and valid and invalid example documents exercised by a validation script. Its discovery documentation contains the full threat model and the normative CORS, caching, and transport requirements.